**Credential inventory for a Claude Enterprise MCP tunnel: what each exposure triggers**

The tunnel stack is the software that an organization runs in its own cluster or host for an MCP tunnel. Several credentials surround it, and they don't all carry the same risk.

| Item | What an exposure means |
|---|---|
| Connect token plus a certificate's private key | An intruder holding both can run a proxy that Anthropic trusts and read your requests. |
| Connect token plus setup token | Compromise response, if both could have been exposed. |
| Private key of the certificate authority (CA) | Compromise response. |
| Private key of the server certificate | Compromise response. |
| `mcp-tunnel` Secret or `data/` directory | Compromise response, because either can hold such a key. |
| One leaked token, with no compromise case applying | Leaked-token response. |

Proof of theft isn't required for the rows marked "Compromise response". The test is whether the item could have been exposed. That response shuts the tunnel down and replaces it.

The last row can move up. A leaked token that you have tried and failed to revoke twice is handled as a compromise. So is a CA or token on the tunnel that nobody can account for, once you have checked the CA fingerprint of each install.

After the tunnel is archived, its tokens still need to be revoked by hand. An Owner opens the **Tunnels** page, changes **Status** to **All**, and opens the archived tunnel. There are two lists to clear, **Setup tokens** and **Connect tokens**, and each entry in them is revoked. The engineer who runs the stack is told about any revoke that fails. For a tunnel whose banner said "This is a beta tunnel," the Owner skips this revocation step.